**A stale deny rule that fails silently**

A configuration meant to block the old background-output tool can keep loading cleanly while doing nothing at all. Claude Code v2.1.277 removed the built-in tool that retrieved background task output, and Claude now uses `Read` on the task's output file. Any deny rule, or any item in the Python Agent SDK's `disallowed_tools` option, that still refers to the removed tool is skipped, and no warning tells you so. The two names affected are `TaskOutput` and `BashOutput`.